**Q: Before I add Civic IQ to Claude, I want to understand what it can modify. I assumed it edits my saved workspaces and maybe other records too.**

It changes less than you assumed. Civic IQ's listing in the Claude marketplace says: "Managing your own alerts is the only thing it changes; everything else is read-only." An alert is a saved search whose new results Civic IQ emails to you daily or weekly, and alerts are part of the paid plans. All the other work is read-only, meaning it retrieves data without altering it. That covers searching solicitations, pre-RFP signals, agency contacts, vendor spend, contracts and nearby agencies, and it also covers pulling signals from your saved Civic IQ digest workspaces.